A retrieval-grounded support prompt is a prompt that makes Claude answer help requests from supplied reference articles. Anthropic's IT support example builds one from five parts, in this order:

1. A role tied to the knowledge base: "You're our IT Support AI that draws on knowledge base data."
2. The entries, inside a `<kb>` block.
3. A rule: "When helping users, always check the knowledge base first."
4. A required format, the `<response>` template.
5. A request that Claude write test questions for itself and answer them from the entries.